Changing or retiring a skill that was distributed to Claude for Government members means updating or removing a plugin, even if the skill was uploaded alone. Members always get a distributed skill packaged in a plugin for Claude Desktop, whichever upload form the administrator chose. Distribution begins when the administrator uploads the skill, standalone or as part of a plugin, in the admin portal.